**Fewer ledger entries for ERP integration in TRES Finance**

Cleaner ERP integration is the reason TRES Finance has rollup rules: many repetitive transactions are replaced by a single aggregated entry for each day or each month. Finding which groups deserve a rule means studying an organization's sub-transaction patterns and basing proposals on that data. In Claude Code, this analysis, along with listing and deleting rollup rules, is the job of the TRES Finance plugin's tres-rollup-rules skill.